**Can an agent on Managed Agents switch models through `fallbacks`?**

Developers who have seen the `fallbacks` field on Claude Messages API requests might look for the same automatic retry in Managed Agents. It isn't offered there, and a refused turn in Managed Agents is handled as the Refusals and fallback guidance lays out. The `fallbacks` field belongs to server-side fallback, a beta feature that retries a refused request on another model and is available only on the Messages API.